# Session recaps in Claude Code

A session recap is a short summary of what has happened in a Claude Code session so far. It comes in two forms, one automatic and one requested.

## The automatic recap

Claude Code shows a single line of recap when you switch back to the terminal after time away. It prepares the line in the background so that it is ready on your return. Four rules govern when it appears:

1. At least three minutes have passed since the last completed turn.
2. The terminal is unfocused.
3. The session has reached at least three turns.
4. It never appears twice in a row.

Every plan and every provider has session recap enabled by default. To stop the automatic version, open `/config` and switch off **Session recap**. In non-interactive mode the automatic recap never shows at all.

## The requested recap

Typing the command below produces a summary at the moment you want one:

```
/recap
```

The command acts only on your own request. Claude Code responds with a notice in place of a recap in two situations: when `/recap` comes in through a message relayed from a Slack, Teams, or project thread, and when it is part of a prompt that a cloud scheduled task sent. A scheduled cloud prompt is therefore not a way to collect recaps.

## Length

Both forms share one ceiling. Claude Code limits automatic recaps and the output of `/recap` to 400 characters, so running the command yourself doesn't raise the limit.